**Which Managed Agents previews carry fragments**

An interface built on Managed Agents (Claude API, beta) might show reply text as it forms and also indicate that the agent has begun extended thinking. These need different previews in `event_deltas[]`. Partial content arrives as `content_delta` fragments inside `event_delta` events, and that is the preview for `agent.message`. The thinking signal consists of `event_start` alone, with no deltas after it, and lasts until the buffered event with a matching id arrives. That start-only preview is the one for `agent.thinking`.